A project that scores low-medium on both of its evaluation axes has a problem, and it should reach at least medium-high on one. That threshold check ends a four-step exercise: state "This project should be evaluated as [basic science/technology development/invention]", define the metric behind each of the X and Y axes, score each Low/Medium/High with reasoning, and check. The framework follows from the goal, with fundamental knowledge (A) pointing to Basic Science, enabling experiments (B) to Technology Development and solving a practical problem (C) to Invention. This is Phase 3 of the bio-research plugin's Optimization Function Selection skill in anthropics/knowledge-work-plugins.